**Putting names on both sides of a request**

Beatriz runs an internal help desk and wants her summary of Claude budget asks to read like "Ana asked, Raj decided." She was planning a separate hand-kept table that maps user IDs to names.

The example response of the Claude API's List Spend Limit Increase Requests endpoint, `GET /v1/organizations/spend_limit_increase_requests` in the beta organization part of the API reference, shows those details inside each request. The `actor` and `resolved_by` objects share one shape:

```json
{
  "deleted": true,
  "email_address": "email_address",
  "name": "name",
  "type": "user_actor",
  "user_id": "user_01WxYzAbCdEfGhJkMnPqRsTu"
}
```

In the example, `type` is `"user_actor"`, `user_id` is a `user_...` ID, `name` and `email_address` are strings, and `deleted` is a boolean. Because the two objects match there, Beatriz can format both with one function, reading `actor.name` and `resolved_by.name`.